**Q: Sankey Diagram Maker shows "Verified" in the Claude marketplace. That's about the developer's identity, correct?**

Correct. The Sankey Diagram Maker plugin, made by Pagespool, carries the Verified developer tier on its marketplace listing at claude.com. The listing explains the label in one sentence: "Verified plugins come from developers whose identity Anthropic has verified." For this plugin, the developer in question is Pagespool, so the tier tells you that Anthropic has verified Pagespool's identity. The definition is worded as a statement about who the developer is.